The `claim-chart` skill in Anthropic's claude-for-legal litigation-legal plugin sets a default for contracts whose goods arrive in separate lots, meaning multiple shipments or deliveries. Claude is to frame the civil element chart as an installment contract under U.C.C. (Uniform Commercial Code) § 2-612, which the skill calls the governing regime. Claude must also flag the choice for the signer in these words: "This is drafted as an installment contract under § 2-612 — confirm that characterization matches the contract's delivery structure."